Settings that define a reviewer and settings that describe one review go to different calls in Claude Managed Agents (Python SDK). The reviewer's `name`, its model (`model="claude-opus-5-6"`), its `system` prompt and its `tools` are passed to `client.beta.agents.create`, which belongs in setup and not in the request path. The `environment_id`, `async_tools={"type": "enabled"}`, `title` and `resources` (such as a GitHub repository) are passed to `client.beta.sessions.create`. The session points back to the existing agent with this argument:

```python
agent={"type": "agent", "id": agent.id, "version": agent.version}
```